Repository permissions are a setting on an identity profile in the configuration of @Claude, the agent that answers `@Claude` tags in a connected chat surface and runs on remote Claude Code sessions. They grant a session the ability to read specific GitHub repos and, optionally, to write to them. According to the `config-guide` skill of the claude-tag-troubleshoot plugin, the permissions are additive across every bound profile, so the session ends up with the union of what all its bound identity profiles allow.